**Is `references/sector-seeds.md` just a plain list of company names?**

No, it holds more than names. In the S&P Global plugin's funding-digest skill, `references/sector-seeds.md` supports the choice of seed companies, the starting names for a sector's company universe. It also carries ⚠️ warnings and alias notes, because some well-known companies are subsidiaries, have been acquired, or need a specific legal name to resolve in S&P Global's system. For known alias mismatches the file lists `company_id` values, and the skill says to use those directly if the brand name fails.